Each night, Kenji's small e-commerce startup needs product descriptions generated for thousands of new listings. Nobody waits on the results in real time; they only need to be ready by morning. The team runs its own 7B-parameter language model on AWS and has no group dedicated to machine learning infrastructure.

This matches the self-hosted-llm-batch-inference skill in the AWS Startups Solution Architecture plugin, listed in the Claude marketplace. The listing says the skill is for a startup without a dedicated ML platform team that needs recurring, latency-tolerant offline inference for a self-hosted 1B to 8B generative language model on AWS. Latency-tolerant means the job can wait for its answers. Kenji's nightly run is recurring and offline, and his 7B model falls inside the 1B to 8B range, so the skill's stated conditions are met.